Teams stuck in an escape room have a clock running, so the venue wants its hint-giving agent, built on Claude Opus 5.5, to respond faster. The venue's self-hosted Claude Managed Agents server uses Microsoft Foundry (`foundry`).

On Foundry, fast mode comes as its own model, `claude-opus-5-5-fast`. All requests to it run in fast mode and cost more than the standard price. Setup takes three steps:

1. Deploy `claude-opus-5-5-fast` in Microsoft Foundry under exactly that name.
2. Add its ID to the settings file and apply the change:

```yaml
models:
  settings:
    claude-opus-5-5-fast: {}
```

3. Set the hint agent's model to `claude-opus-5-5-fast` and leave out `speed` (`Speed` in C# and Go).

Avoid setting `fast_supported` on the standard `claude-opus-5-5` model, which makes every turn fail for agents that request fast mode.